`keepAlive` in Model Context Protocol (MCP) proposal SEP-1686 (Tasks, created 2025-10-20) is the time in milliseconds that a task's results stay available after completion. Receivers, the parties executing tasks, MAY override the requested duration, but MUST include the actual `keepAlive`, or `null` for unlimited, in `tasks/get` responses:

```json
"result": {
  "taskId": "786512e2-9e0d-44bd-8f29-789f320fe840",
  "keepAlive": 30000,
  "status": "submitted"
}
```

After a task is `completed`, `failed` or `cancelled` and its `keepAlive` has elapsed, the receiver MAY delete the task and its results. SEP-1686 is a historical record of the experimental tasks feature in the `2025-11-25` specification.